**Filling in a platform matrix for Claude features. What goes in the row for thinking?**

Mark thinking, the feature that lets Claude reason before it answers, as stable on all seven of these platforms:

- Claude API
- Claude Platform on AWS
- Amazon Bedrock
- Amazon Bedrock (bedrock-runtime)
- Microsoft Foundry
- Claude Models on Google Cloud (Anthropic managed)
- Claude Models on Google Cloud (Google managed)

If your matrix has a data retention column, enter that thinking is eligible for zero data retention (ZDR). Add a footnote to that cell, because restrictions apply to Covered Models and the eligibility is therefore not unconditional.